**Q: A teammate mentioned that Claude Code has a `REPL` tool, but it never shows up in my sessions. Is it a Python shell that I have to install?**

It isn't a Python shell. `REPL` is one of Claude Code's built-in tools, and the language it executes is JavaScript. Specifically, it runs the JavaScript that Claude itself writes while working in Code Mode. The tool is available only when Code Mode is on, so a session with Code Mode off won't have `REPL`. Check that first, since it would explain why your teammate sees the tool and you don't. For ordinary shell commands in your environment, Claude Code has a separate tool named `Bash`.